**`middle_click` in the computer toolset**

`middle_click` belongs to the computer toolset in the Claude API's beta Messages reference. Its tool-use block is `BetaComputerMiddleClickToolUseBlock`, and the block's `input` is a `BetaComputerMiddleClickInput`. The action clicks the middle mouse button at a specified (x, y) pixel coordinate. If the call omits `coordinate`, the middle button is clicked at the cursor's current position.

```
BetaComputerMiddleClickToolUseBlock
  type: "tool_use"
  input: BetaComputerMiddleClickInput
  name: "middle_click"
  toolset_name: "computer"
```